**I'm writing an onboarding note for new hires. Which links cover chatting with Claude and getting help?** *Some of them aren't engineers, so I'd like to keep it short.*

Three links will do. For chatting with Claude, send them to claude.ai. For questions, there are two contacts: the support team at support.claude.com and the Discord community at anthropic.com/discord. Your note could say: "Want a conversation with Claude? Go to claude.ai. Have a question? Contact support or the Discord community." For the engineers, consider one extra line pointing to the Claude Console at https://platform.claude.com/, where developers craft and test prompts in the browser.